Getting from sign-in to populated CRM views takes five steps in the pattern drawn from Zoom's sample CRM app. Sign-in happens through Zoom OAuth, after which the server keeps session state for the access and refresh tokens. The interface then shows the Smart Embed iframe, issues a click-to-call command and listens for events. Finally, call history and contact data are retrieved by the backend for the CRM views. The Zoom plugin for Claude extracted this lifecycle from the CRM-Sample repository and documents it in its phone skill's `crm-sample-validation.md`.